# Design note: wrapping the memory store services of the Anthropic Go SDK

**Goal.** Our Go package needs a thin layer over the beta memory store API in anthropic-sdk-go, with one log line per HTTP request. This note records how the SDK's shape drives the layer's shape.

**Three groups.** The wrapper mirrors the SDK: `client.Beta.MemoryStores` for stores, plus its sub-services `Memories` and `MemoryVersions`.

**Verbs to log.** For stores, `New` is POST and `List` is GET on /v1/memory_stores, while `Get` is GET and `Update` is POST on /v1/memory_stores/{memory_store_id}. A single memory lives at /v1/memory_stores/{memory_store_id}/memories/{memory_id}, where `Get`, `Update` and `Delete` map to GET, POST and DELETE. The log must record updates as POST in both groups.

**Named actions.** Two operations are POST requests to a suffix. `MemoryStores.Archive`, given a `memoryStoreID` and `anthropic.BetaMemoryStoreArchiveParams`, calls /v1/memory_stores/{memory_store_id}/archive. `MemoryVersions.Redact`, given a `memoryVersionID` and `anthropic.BetaMemoryStoreMemoryVersionRedactParams`, calls /v1/memory_stores/{memory_store_id}/memory_versions/{memory_version_id}/redact and returns `*anthropic.BetaManagedAgentsMemoryVersion`. We expose archiving apart from `MemoryStores.Delete`, which takes `anthropic.BetaMemoryStoreDeleteParams` and sends DELETE /v1/memory_stores/{memory_store_id}.

**Result types.** The layer cannot use one result type per group, for two reasons:

- Deletions have dedicated types. A store deletion returns `*anthropic.BetaManagedAgentsDeletedMemoryStore`, and a memory deletion returns `*anthropic.BetaManagedAgentsDeletedMemory`.
- Memories differ between single and list calls. `New`, `Get` and `Update` return `*anthropic.BetaManagedAgentsMemory`, but `Memories.List`, called with a `memoryStoreID` and `anthropic.BetaMemoryStoreMemoryListParams`, returns `*pagination.PageCursor[anthropic.BetaManagedAgentsMemoryListItemUnion]`.

**Decision.** Each wrapper function returns the SDK's own type unchanged.